"Orientation" and "substantive work" are separate categories in the Haiku coding block, Anthropic's coding-workload system prompt for Claude Haiku 4.5 executors using the beta advisor tool. Orientation means finding files, fetching a source, or seeing what's there, and it precedes the advisor call. Substantive work means writing, editing, or declaring an answer, and it follows the call. Tasks longer than a few steps get at least one consult before committing to an approach and one before declaring done. Short reactive tasks need no repeated calls.